Before handing his prospecting to an assistant, Tobias, who owns a small machine shop, wants to know what happens in what order and where he can step in.

The grow-pipeline skill in Anthropic's Small Business plugin runs a chain of four steps. First comes a web-native market read for context. Then three other skills run in turn: `lead-finder` builds the prospect list, `outreach-composer` writes the copy, and `crm-autopilot` keeps the record.

Tobias approves at every handoff between steps. Each chained skill also has its own gates, meaning points where work waits for the owner's decision, and grow-pipeline does not loosen any of them. One yes from Tobias does not cover the whole chain: the skill treats the list, the copy, the send and the CRM write as four separate decisions.